Previous use of the beta Enterprise Frontier Safeguards (EFS) earns a workspace no program access once it sits on Legacy ZDR. Its requests receive Claude's standard cyber safeguards, and it can't use the Claude Mythos models bundled with the program, unless the organization has the right authorization from Anthropic. That authorization, to use Claude Fable or Claude Mythos models under Legacy ZDR, is called a data retention exemption, and it must cover the Cyber Verification Program.